**Which fields does `InputRequiredResult` have, and should my validator reject unknown keys?**

*I'm writing a strict parser for Model Context Protocol 2026-07-28 results and want the full field list.*

`InputRequiredResult`, which a server returns when it needs additional input before completing a request, is defined like this:

```ts
interface InputRequiredResult {
  _meta?: ResultMetaObject;
  resultType: string;
  inputRequests?: InputRequests;
  requestState?: string;
  [key: string]: unknown;
}
```

Only `resultType` is marked required, and the schema's examples give it the value `"input_required"`. `inputRequests`, `requestState` and `_meta` are optional individually, though at least one of `inputRequests` or `requestState` MUST be present. The index signature `[key: string]: unknown` permits arbitrary additional keys, so an unrecognized key doesn't make the result invalid.